**Twelve screenshots plus nine close-ups**

Take a browsing conversation whose history carries 12 screenshots and 9 `zoom` images. That adds up to 21, which passes the threshold of 20 at which the Claude API tightens its size limit for each image. A picture acceptable in a shorter request may now be too big, and the request fails with `invalid_request_error` before Claude sees it. This is the stricter per-image limit as it applies to the browser use tool, `browser_toolset_20260801`; resizing captures before returning them is the remedy.